In a chat interface that shows Claude's reply as it is produced, the user looks at an empty reply area from the moment the prompt is sent until the model generates the opening token. That gap matters particularly when a Claude API application uses streaming, which sends output back before the response is finished, in order to feel responsive. The metric that measures the gap is time to first token, abbreviated TTFT.